Tobias manages a twelve-person architecture studio and handles its software subscriptions. Several designers have asked to use add-ons inside their everyday conversations with Claude, and before he answers, he needs to know which subscriptions include that ability and whether it has been fully released.

The feature is plugins in Claude chat, and it is generally available on four plans: Pro, Max, Team, and Enterprise. If the studio is on Team, the designers have it; a freelancer the studio works with on Pro or Max has it too. On any of these plans, plugins can be installed and used in chat, where they appear on the web and in the Chat tab of Claude Desktop. Tobias only has to confirm that each person's account is on one of those four plans.